Automatic caching turns on prompt caching in the Claude Messages API with one field. You add a single `cache_control` at the top level of the request body and leave the individual content blocks unmarked. The system then places the cache breakpoint, the point that ends the cached prefix, on the last cacheable block. It works on every platform except Amazon Bedrock (`bedrock-runtime`).

```json
{ "cache_control": { "type": "ephemeral" } }
```